Preventing empty `end_turn` responses in the Claude Messages API starts with how tool output is returned. If user text follows each tool result in the history, Claude ends its turn to match that pattern. The fix is to send the `tool_result` block alone. These Python `content` lists for the user message show both forms.

```python
# Incorrect: text after the result
content = [
    {"type": "tool_result", "tool_use_id": "toolu_123", "content": "6912"},
    {"type": "text", "text": "Here's the result"},
]

# Correct: only the result
content = [
    {"type": "tool_result", "tool_use_id": "toolu_123", "content": "6912"}
]
```